**Dash in the Claude Marketplace**

Dash is a macOS application for browsing API documentation, and the Claude marketplace carries a plugin of the same name that connects Claude to it. Once the plugin is added, Claude can search and browse the documentation held in a user's Dash library without the user leaving the conversation. The listing summarizes the plugin in one line: "Search and browse documentation from Dash, the macOS API documentation browser."

Dash organizes its documentation into units called docsets, named for the language, framework or tool they cover. According to the marketplace listing, Dash supports 200+ of them. The examples it names span several kinds of technology. Programming languages include Swift, Python, JavaScript, TypeScript, Ruby, Go, Rust, Java and C++. React, Node.js, Django and Ruby on Rails appear among the frameworks and runtimes, while PostgreSQL and Docker round out the named set, followed by "many more."

Through the plugin, Claude can perform four kinds of work against that library. It can list which docsets are installed, search across both documentation and code snippets, load a documentation page in full, and turn on full-text search for a particular docset. The docsets that Claude reaches this way are the ones in the user's own Dash documentation library, which is why listing the installed docsets is one of the plugin's capabilities.